**Q:** What criteria does type-design-analyzer grade on, and at what point in the work should I bring it in?

**A:** The `type-design-analyzer` agent in Anthropic's PR Review Toolkit plugin reviews type design quality and invariants. It rates four dimensions, each on a 1-10 scale: type encapsulation, invariant expression, type usefulness and invariant enforcement. Three moments suit it: when you introduce new types, when you create a pull request that involves data models, and when you refactor type designs. You can name one type or point it at the whole pull request, as the README's trigger examples show:

```
"Review the UserAccount type design"
"Analyze type design in this PR"
"Check if this type has strong invariants"
```